When an admin wants adoption of Claude to grow from within teams, Claude Academy's advice is to recruit people in every department who show Claude at work in real workflows. Because these people sit inside the team, the push for adoption comes from there. Claude Academy calls them champions and lists identifying and enabling them among the starting steps for an organizational rollout.